**What `cited_text` holds and what it costs in output tokens**

`cited_text` reproduces, as one string, the full text of every block in a cited range. In a `search_result_location` citation from the Claude Messages API, its value is the slice below, concatenated, where `content` is the array of text blocks in the `search_result` you sent:

```
content[start_block_index:end_block_index]
```

The blocks appear complete, not as excerpts. However long the string is, it is not counted toward the response's output tokens.